**Q: I'm new to Cowork projects. One of my threads is now marked as resolved, and I didn't touch it. Is it closed permanently?**

It isn't permanent. Claude marks a thread as resolved when the thread's work is done, which is why the status changed without any action from you. To pick it up again, reopen the thread from its menu. A resolved thread also opens by itself when there is something new in it. A Cowork project has threads when your organization deploys Claude Desktop with its own model provider and has turned on the project coordinator.